`max_tokens` and `output_config.effort` can each be set on an entry in the `fallbacks` field of server-side fallback, the beta Claude API feature that retries a refused request on another model. Either setting limits what that entry's fallback model writes. Because the attempt that answers a request is billed at its model's prices, these settings are a way to cap an attempt and control spend.